On her first afternoon with an unfamiliar repository, a junior developer named Mei searches for the application's source code and finds mostly Python orchestration, workflows and prompts. She cannot tell which code is the tool and which is the product.

The onboarding guide of riv2025-long-horizon-coding-agent-demo, Anthropic's archived demo of an agent that builds apps from GitHub issues, separates the two with its own terms. The "harness" is the repository's own codebase, the system that runs the agent. It is not the app being built. The "generated app" is the code the agent writes, an application called Canopy.

Mei should look for Canopy on the `agent-runtime` branch, where the generated app lives. The agent clones `main`, checks out `agent-runtime` and commits its work there. That branch is wiped on `make reset`.